**Comparing the arguments of `anthropic_service_account`**

The `anthropic_service_account` resource belongs to the Anthropic Terraform provider (`anthropics/anthropic`) and manages a service account, a named non-human identity in an Anthropic organization. It takes one required argument and three optional ones: `deletion_protection`, `organization_role` and `description`. They differ in type, default and behavior.

**`name` (required, String).** No in-place update exists for this argument. A changed name causes a replacement, in which Terraform destroys the resource and re-creates it.

**`deletion_protection` (optional, Boolean).** The default is `true`. The argument decides whether Terraform refuses to destroy or replace the service account, either of which archives it. Order matters here: anyone who intends to destroy or replace the account must set the value to `false` and apply that change before going further. Since a new `name` forces replacement, a rename falls under this rule too.

**`organization_role` (optional, String).** This sets the org-level role. Two values are available, "admin" and "developer", and the default is `developer`. Removing the line from the configuration keeps the current value. An account configured as "admin" therefore stays "admin" after the argument is taken out.

**`description` (optional, String).** It holds free text that describes the account.

A block that sets all four arguments looks like this:

```terraform
resource "anthropic_service_account" "example_service_account" {
  name                = "ci-deploy-bot"
  description         = "Deploys from CI"
  organization_role   = "developer"
  deletion_protection = true
}
```